A Java meeting-notes app sets its Claude key in code and also loads settings from the host machine. Its developers learned to be wary of that combination, because a stray secret on the host sometimes went out with requests, or in place of theirs.

That was behavior of the Anthropic Java SDK v2, where a key or token found by the builder method `fromEnv()` could be sent as well as the configured one, or instead of it. In Java SDK v3, which uses API version `2026-10-21`, the credential set on the builder (`apiKey`, `authToken` or `configurationProvider`) is the only one. `fromEnv()` then takes no credential from the environment or from a profile on disk, whether it is called before or after.

```java
AnthropicClient client = AnthropicOkHttpClient.builder()
    .fromEnv()
    .apiKey(apiKey)
    .build();
```

In v3 this client authenticates with `apiKey`, and swapping the two calls doesn't change that.